**Q: Am I reading the Brand Voice plugin correctly that voice never changes between, say, a proposal and a Slack message, and only tone moves?**

Yes. The brand-voice-enforcement skill in Tribe AI's Brand Voice plugin works from a "voice constant, tone flexes" model. Voice is the brand's personality and stays constant across all content, while tone adapts by content type and audience. To apply voice, the skill has Claude use the "We Are / We Are Not" attributes from the guidelines, incorporate approved terminology while rejecting prohibited terms, and follow the brand's messaging framework and value propositions.